The Vanta connector plugin, found in the Claude marketplace on claude.com, works with a user's trust management program within Vanta. Its listed tools for risk and third parties include `createRiskScenarios`, `createTPRMVendorCustomFields` and `createThirdPartyTicket`. As with the plugin's other tools, these are available according to the connected organization's enabled features and the user's permissions.